The Secrets rule in REVIEW.md of the Anthropic Terraform provider says that a credential must not reach the state file or a saved plan. Marking an attribute `Sensitive` is not sufficient, because that alone only hides the value in plan output while Terraform still stores it. Hand-written code that adds an attribute carrying a credential must make it write-only, using a pair of attributes:

- `<name>_wo`, with `WriteOnly` set
- `<name>_wo_version`, a sibling that says when to send the value again